# Troubleshooting null plugin fields in the Compliance API activity feed

These symptoms arise when processing plugin records from `GET /v1/compliance/activities`, the activity feed of Claude Platform's Compliance API.

**A `plugin_installation_preference_updated` record has no `plugin_id`.**
This activity logs an org admin's change to a plugin's installation preference. Its `plugin_id` identifies whichever plugin had that name in that marketplace when the change was made. The field may be null or absent in two situations: the activity was recorded before the field was introduced, or the plugin could not be found, for example because it had already been deleted. Fall back on `marketplace_id` and `plugin_name`, which are non-optional on this type.

**`group_id` is null on the same activity.**
Nothing was lost. A null `group_id` means that the change applied at the organization level. A group-level override instead carries a tagged group ID in `group_id` and the group's name in `group_name`. Label the null case as org-level, not as an unknown group.

**A user disabled a plugin, but the preference filter returns nothing for it.**
A user's choice for their own account has different types: `claude_plugin_disabled` and `claude_plugin_enabled`. Include them in `activity_types[]`.

**The `marketplace_id` fallback fails on those user records.**
On `claude_plugin_enabled` and `claude_plugin_disabled`, `marketplace_id` names the marketplace the plugin was installed from, but it is optional and nullable, as are `plugin_id` and `plugin_name`. Code written for the admin activity has to tolerate all three being missing here.

**An expected record is not in the results.**
A page can hold fewer than `limit` activities while `has_more` is `true`. Keep paging until `has_more` is `false`.